**I'm sending the titles beta header to Claude Sonnet 4.6 on Bedrock's `bedrock-runtime` endpoint and getting a 400. I thought that model supported thinking titles. Did I misread?**

You read it correctly, but a caveat comes with it. On Amazon Bedrock's `bedrock-runtime` endpoint, thinking titles (short status lines streamed during Claude's reasoning) have beta status on the Messages API for Claude Opus 4.6, Opus 4.5, Sonnet 4.6 and Haiku 4.5. Those Claude 4.6 and earlier models might nonetheless reject the `thinking-display-titles-2026-12-01` header with a 400 error.

When that happens, drop the header and set `thinking.display` to something other than `"titles"`. Change both, because `"titles"` with no beta header also produces a 400 error.